A museum's education coordinator, Tobias, inherited a forty-slide presentation that docents use for training. He needs to add slides about a new exhibit, and he wants them to match the older ones so that the additions don't stand out. Next month he also has to make a fresh presentation on the museum's standard template.

Both jobs suit Claude for PowerPoint. Anthropic's changelog says that Claude follows the look and conventions of the deck or template that a user adds to. When Tobias adds the exhibit slides to the docent deck, Claude follows how that deck looks and the conventions it already uses.

For the new presentation, Claude for PowerPoint starts from the user's templates, so the museum's own template serves as the starting point for the deck that Claude builds.